"Publish to org," on a Claude Team or Enterprise plan whose organization doesn't require review, publishes the skill to the organization's library, where everyone in the organization can install it. One condition can delay this: if the organization has security scanning turned on, the skill isn't listed for others until it passes the scan. The scan usually takes a few minutes.